**Under what conditions does `kubernetes: { role: cma-server }` work for Vault login?**

It has two requirements on a self-hosted Claude Managed Agents server with a `hashicorp_vault` secret store.

First, the server pod must have a service account token, since the server logs in to HashiCorp Vault with it. That limits the method to a Kubernetes install of your own. The server Helm chart gives the server's pods no such token, so chart installs can't use this method and should use `approle`.

Second, the Vault Kubernetes role has to be bound to the namespace and service account of the server. Don't bind it to `cma`, which is the namespace of the sandboxes.

```yaml
secret_store:
  type: hashicorp_vault
  address: https://vault.internal:8200
  prefix: cma-server/prod/
  kubernetes: { role: cma-server }
```